**Code review: a tenant rule for the security-guidance plugin**

A teammate proposed this addition to `.claude/security-patterns.yaml`, the file that adds custom string-match rules to the per-edit check of Claude Code's security-guidance plugin:

```yaml
patterns:
  - rule_name: tenant_unfiltered_query
    regex: "\\.objects\\.all\\(\\)"
    substrings: [".objects.all()"]
    paths: ["src/tenants/**"]
    reminder: "Multi-tenant code must filter by org_id."
```

**Comment 1, on the match fields.** A rule supplies either `regex`, a Python regex matched against the edited content, or `substrings`, a list of literal strings. Keep one of them.

**Comment 2, on `paths`.** Globs are compared with the full file path, so a project-relative pattern needs a `**/` prefix. Change it to `**/src/tenants/**`. If some files should be left out, the optional `exclude_paths` list skips them and matches the same way.

**Comment 3, on the text fields.** These are fine. `rule_name` is the identifier shown in the warning, and `reminder`, which is appended to Claude's context, is far below its 1 KB cap.

**Comment 4, on limits.** The plugin loads up to 50 custom rules, so watch the count as this file grows. It also skips regexes that look prone to catastrophic backtracking, so keep expressions simple like this one.

**Comment 5, on the pull request description.** It says the rule "prevents" unfiltered queries. It doesn't: none of the plugin's layers block writes or commits. Claude receives the warning as an instruction and addresses it in the conversation. The plugin is one defensive layer among several, and it is no complete security solution.

Revised rule:

```yaml
patterns:
  - rule_name: tenant_unfiltered_query
    regex: "\\.objects\\.all\\(\\)"
    paths: ["**/src/tenants/**"]
    reminder: "Multi-tenant code must filter by org_id."
```